# Troubleshooting: browser messages during Claude apps gateway sign-in

Use this entry when a developer's browser stops a Claude apps gateway sign-in. Match the message first, since each one has a separate cause.

## "This request came from another site and was blocked"

A form POST arrived from another site and was blocked as cross-site request forgery (CSRF) protection. This result is expected for embedded or proxied pages. Have the developer open the verification link directly.

## Chrome refuses the Approve button

The message reads "Refused to send form data … violates … Content Security Policy directive: form-action", and the same page works in Safari or Firefox. Chrome applies `form-action` to the whole redirect chain, and your identity provider (IdP) redirects onward to a second host that isn't allowlisted.

1. Open the Approve page in Chrome.
2. Open DevTools → Console and read which origin was blocked.
3. Add that origin, and every other additional origin in the chain, to `oidc.form_action_origins` in `gateway.yaml`.

## The IdP sign-in finishes, then the callback fails

Chrome shows a Content Security Policy error here too, while Safari says "this sign-in link has expired". The IdP sent the code back using `response_mode=form_post`, which auto-submits a cross-origin POST to `/oauth/callback`. The gateway asks for `response_mode=query`, so make sure the IdP honors that request.

## Telling the two Chrome errors apart

Check the timing and a second browser. A failure at the Approve button that Safari and Firefox don't share calls for `oidc.form_action_origins`. A failure after the IdP sign-in completes, which Safari also shows as an expired link, is the response mode problem.